**How to prepare a call that lists clinical notes with the Zoom Healthcare API**

These steps follow the healthcare reference (`skills/rest-api/references/healthcare.md`) in the Zoom plugin for Claude, found in Anthropic's knowledge-work-plugins repository.

1. **Find the endpoint in the reference.** The file is intended for endpoint discovery and inventory, and it states that its methods and paths are generated from the `paths` object of the official Zoom API Hub. The listing operation appears there as `GET /clinical_notes/notes`, with the operation ID `GetClinicalNote`.

2. **Add the base URL.** The reference gives it as `https://api.zoom.us/v2`. Joined with the path, the request line is:

```
GET https://api.zoom.us/v2/clinical_notes/notes
```

3. **Consult the canonical definition if the path needs confirming.** The reference points to the OpenAPI JSON at https://developers.zoom.us/api-hub/healthcare/methods/endpoints.json as its canonical source.

4. **Check the scopes before implementing.** The reference warns that scope names are defined per operation and frequently use granular scope names. It directs developers to the Zoom API Hub page for the operation, here `GetClinicalNote`, to read the exact scopes. For authentication details it links to `authentication.md` in the same references folder.

5. **Turn to the examples only for orchestration.** The rest-api skill's `examples/` folder is there for orchestration patterns. Path names should not be taken from it, because the reference says that the folder is not their canonical source.